**Worked example: an employee's errands through the Sana from Workday connector**

Suppose an employee's organization uses Sana from Workday, the connector that links Claude to Sana and brings Workday agents, data and actions into Claude. The employee has four errands, each of a kind that the plugin's Claude marketplace listing says can be done without leaving Claude. Whether all four are open to this employee depends on the organization's entitlements and configuration.

1. **Checking time off.** The employee asks about time off, and could ask about pay in the same way. Sana and other enabled agents use only the worker and organization information that this person is allowed to see.
2. **Finding a policy answer.** The employee asks a policy question in the same conversation.
3. **Submitting an expense.** Here the request moves from reading information to completing an action in Workday. The connector lets enabled agents complete supported actions.
4. **Managing an approval.** The listing covers supported approvals, so the employee can manage an approval of a supported kind.

According to the listing, each of these requests follows the roles, permissions, approval chains and audit controls already configured in Workday. The expense in step 3 therefore follows whatever approval chain Workday already has configured for it.

Use of the connector throughout is subject to the customer's Universal Main Subscription Agreement (UMSA) and to the End-User License Agreement at https://www.workday.com/en-us/legal/end-user-agreement.html.